Gaining entry to every Claude Platform workspace at once, or losing entry to most of them at once, points to a change in a member's organization role. Full access arrives automatically when the member is promoted to admin or billing. The loss happens when an admin or billing member is demoted to user or developer, after which only the workspaces with a manually assigned role remain open to them.